**Q: Okay, my values notes for the AI Fluency for K-12 Educators context document are done! What do I actually say to the AI, and should I describe particular kids so it gets my class?**

Do not include any student-identifying details. For this step of the Claude Academy exercise, open a conversation with AI and tell it that you are an educator building a context document for future AI collaborations. That document is a short, reusable summary that gives AI context about you.

Share your values notes, then ask the AI to interview you about five things: your role, your students, your constraints, your goals, and the values you want guiding your AI use. Keep the exchange conversational. Your students are one of the interview topics, so discuss them in a way that identifies no one.